**Q: Topics for Anthropic's December 2026 Claude roadmap review? Anything for admins?**

Admin content was on the announced agenda. Anthropic said that "Claude Rearview Roadmap Review: December 2026," a live webinar scheduled for December 17, 2026, would show attendees which recent launches are ready to turn on and which admin settings come with them. It was also to go through what had changed in three areas: Claude apps, enterprise controls and the Claude Platform. Finally, attendees were to learn where to find setup guides for everything the session covered.